Two copies of a conversation exist when someone uses Claude in Excel, PowerPoint, Word, or Outlook: one held locally in the browser and one sent to Anthropic. A user can wipe the local one whenever they like, but doing so leaves the messages and attached files on Anthropic's side in place. The local wipe is done by clearing chat history from Settings in the Claude for Microsoft 365 add-ins.